**Worked example: annotating a workflow run in Claude Managed Agents**

The list below is an illustrative excerpt from a multiagent Claude Managed Agents session that includes a workflow run. It shows one possible sequence and is not a guaranteed order.

```
1  workflow_run.created
2  workflow_run.status_running
3  workflow_run.phase_started
4  session.thread_created
5  session.thread_status_running
6  span.model_request_start
7  span.model_request_end
8  agent.thread_context_compacted
9  agent.thread_message_sent
10 session.thread_status_idle
11 workflow_run.phase_ended
12 workflow_run.status_ended
```

Lines 1 and 2 record that the run exists and is running. An idle run would emit `workflow_run.status_idle`. Lines 3 and 11 bracket one phase, and line 12 closes the run and carries its `result`. Had the run hit an error, or had the server refused to start it, `workflow_run.error` would report that.

Line 4 cannot be attributed from its type alone, because the same event announces a spawned subagent thread and an advisor consultation (thread name `anthropic.advisor`). The deciding field is `workflow_run_id`. It holds the run's id when a workflow run created the thread and is `null` on every other thread.

Lines 5 and 10 are thread status transitions, and line 10 includes a `stop_reason`. The other two transitions are `session.thread_status_rescheduled` and `session.thread_status_terminated`. Line 9 is a message between threads: `to_session_thread_id` gives its target, and the counterpart event `agent.thread_message_received` identifies the sender with `from_session_thread_id`.

Lines 6 and 7 enclose one model inference, and line 8 says the conversation context was compacted. In an outcome-oriented session, `span.outcome_evaluation_start`, `_ongoing` and `_end` would also appear to report the grader's progress.